Six departments at a department-store group all want to edit the same shopping assistant. The chief architect proposes giving each department its own smaller assistant so they stop breaking one another's work.

Anthropic's guide to the anatomy of effective commerce agents (September 2026) recognizes the problem. Search, checkout, pricing, marketing tech, customer care, and the catalog platform each own systems the agent depends on, and each ships on its own cadence. Unlike a service, an agent has no strict module boundary protecting the others: a change made by the pricing team shares a context window with checkout.

The guide calls splitting into many subagents, one per business unit, "the tempting fix," and recommends against it for quality reasons. It favors a process for de-risking multi-team collaboration: single owners for skills and tools, changes that ship with their eval cases, and a place for the agent in the release calendar.